**Slower but still running: throttled self-hosted Claude Code sessions**

Sessions that use all the processor time their container allows run more slowly and keep going, since the kernel throttles the container instead of killing anything in it. In a Claude Code self-hosted environment (public beta on Team and Enterprise plans), the starting suggestion for a single session is to request 2 CPUs and cap at 4, which gives builds room to burst past the requested amount. You set these as the CPU request and CPU limit on the runner's container, in Kubernetes terms or your platform's equivalent, and adjust them as a starting point.